**I'm optimizing for latency. Must `latency_s` be the report's headline for the loop to chase it?**

*Using `/claude-api hillclimb`; the report keeps leading with Pass.*

No, `_state.json` handles the two separately. The headline is the first entry of kind `binary` in `metrics`, or `metrics[0]` when none is binary, so list order controls it. The optimization target lives in `goal`, which names the metric or perf field, its direction, and the metrics that must be held:

```json
{ "goal": {"target": "latency_s", "direction": "lower", "hold": ["pass"]},
  "metrics": [
    {"id": "pass",    "kind": "binary", "label": "Pass"},
    {"id": "quality", "kind": "judge"}
  ] }
```

With this fragment the report still leads with `pass`, while `best`, the winning round, is picked against the goal: lower latency with `pass` held.